At an agricultural cooperative, one developer babysits a chain of small scripts every harvest season. The first gathers crop-trial reports, the second compares them, and a person then rebuilds the results by hand as a spreadsheet and slides for the members' meeting. The developer would like one agent to carry the job from the first question to the final files, even if it runs all afternoon.

Claude Fable 5.2 is the Claude model built for demanding reasoning and long-horizon agentic work, meaning tasks that an agent pursues over many steps. Its typical uses match this job: agent sessions that last for hours, multistep deep research, and analysis taken through to a finished document, spreadsheet, or deck. To select it on the Claude API, the developer uses the model ID `claude-fable-5-2`.